With Inference hooks, a Claude Enterprise organization places its own AI security server in front of the model. That server is an HTTPS service, operated either by the organization or by its security vendor. On each governed prompt that a user submits, Anthropic forwards the conversation transcript to the server and holds inference until an allow or deny verdict comes back. A request that receives a deny never reaches Claude. Developers build the server that evaluates the requests, while security and compliance teams rely on it to enforce data policies inline.